**Worked Example: Matching a Store's Needs to the Amazon Location Service Plugin**

Suppose a developer is building an online store and has the Amazon Location Service plugin for Claude. The developer works by asking Claude to help add location features, using example prompts from the plugin's listing.

*Checkout.* The request is "Add address verification to my checkout form using Amazon Location Service". Address verification is one of the plugin's six capability areas, and a bundled implementation guide covers address input workflows.

*A map page.* The developer asks, "Add an interactive map to my web app using Amazon Location Service". This falls under interactive maps with MapLibre GL JS. The guide on dynamic map rendering deals with style customization, markers and popups.

*A search box.* "Implement a places search autocomplete with Amazon Location Service" belongs to the places search and geocoding area, where the bundled guidance covers text and nearby search with autocomplete. The same area fits "Set up geocoding to convert addresses to coordinates in my app".

*Directions.* The prompt "Calculate a driving route between two addresses and display it on a map" falls under route calculation and optimization. The related guide covers multi-stop route calculation with turn-by-turn navigation.

These requests touch four of the six capability areas. The remaining two are geofences and device tracking, and API key management, neither of which is named in the listing's five example prompts.